**`path` rules for `anthropic_skill`**

The `path` argument in an `anthropic_skill` `file` block sets a file's location within the skill that the Anthropic Terraform provider publishes. All paths in the resource start with the same top-level folder. `SKILL.md` sits directly inside that folder, as in `my-skill/SKILL.md`. The folder's name must also match the `name` in the frontmatter of `SKILL.md`, so the blocks below require that `name` to be `my-skill`.

```hcl
file {
  path   = "my-skill/SKILL.md"
  source = "my-skill/SKILL.md"
}

file {
  path   = "my-skill/reference.md"
  source = "my-skill/reference.md"
}
```